**Two limits on trimming thinking within a turn**

For Claude to finish a tool round with its reasoning on a preserved thinking model such as Claude Sonnet 5.6, the Claude API request needs the thinking from the turn whose tool call is still open. Return it with that turn. When you do omit thinking, avoid removing one block from an unbroken run inside a turn, since the check treats the run as a unit. The all-or-none requirement applies to thinking blocks that have no other block separating them.